**`has_more` in List Message Batches**

`has_more` is a boolean field in the response of the Claude API's List Message Batches endpoint (`GET /v1/messages/batches`, beta reference). It indicates whether more results exist in the page direction that was requested. The direction comes from the cursor parameter: `after_id` asks for the page after an object and `before_id` asks for the page before one.